# Removing a service account from a workspace in the Claude API

The Claude API's Remove Workspace From Service Account endpoint takes a service account out of a workspace. The request is a DELETE whose path starts at the service account and ends at the workspace:

```
DELETE /v1/organizations/service_accounts/{service_account_id}/workspaces/{workspace_id}
```

Both placeholders are string path parameters. `service_account_id` is the ID of the service account, and `workspace_id` is the ID of the workspace. The endpoint also accepts an `anthropic-version` header, which is a string and is optional.

A membership links two things, so it can be addressed from either end. This endpoint names the service account first. Its mirror, `DELETE /workspaces/{workspace_id}/service_accounts/{service_account_id}`, names the workspace first and removes the same membership.

On success the endpoint answers 200 with a JSON object of three fields:

- `type`, whose value is `"service_account_workspace_member_deleted"`
- `service_account_id`, the tagged service account ID (of the form `svac_...`) named in the delete request
- `workspace_id`, the tagged workspace ID (of the form `wrkspc_...`) named in the delete request

The two IDs repeat what the caller asked to delete. Removal is idempotent, meaning that repeating the call is harmless: a request for a membership that has already been removed still returns 200. One case returns 200 without removing anything, and that is a DELETE aimed at the service account's implicit membership in the default workspace, which persists.

Calls are authorized with an OAuth access token that carries the `org:admin` scope.